**Worked Example: Saving a Session's Learnings with /revise-claude-md**

Suppose a developer has the CLAUDE.md Management plugin installed and has just finished a productive session with Claude in a repository. Over the session, a useful bash command was discovered, a particular code pattern was followed, and a quirk of the environment came up. None of this is yet written in the project's CLAUDE.md files, the files that act as project memory.

The developer runs the plugin's command:

```
/revise-claude-md
```

This is the moment the command is designed for, since it is meant to be run after a productive session to capture new insights. All three findings match the kinds of learning it helps capture at the end of a session: bash commands discovered, code patterns followed and environment quirks encountered.

The command then suggests updates. Each is directed at the appropriate file, which may be a CLAUDE.md file or a .claude.local.md file.

Nothing has been written yet. The plugin displays what it proposes as diffs, which set the changed text against the existing text, and the developer reads them. Only with the developer's approval does the plugin apply the changes.

The exercise serves the purpose stated in the plugin's marketplace listing, which is to keep project memory fresh and effective so that Claude has the context it needs to work efficiently in the codebase.